# A Timeline of the Zoom Plugin's React `Chat` Component During a Session

This sequence traces what the React `Chat` example does over one session. The component is written for the Zoom Video SDK for Web and belongs to the partner-built Zoom plugin in anthropics/knowledge-work-plugins. `chatClient` is the ChatClient returned by `client.getChatClient()`.

1. **Setup runs.** An effect that depends on `[client, chatClient]` reads past messages from `chatClient.getHistory()`, possible recipients from `chatClient.getReceivers()` and the chat permission from `chatClient.getPrivilege()`. It then uses `client.on` to listen for `chat-on-message`, `chat-privilege-change`, `user-added` and `user-removed`.

2. **A participant joins or leaves.** On `user-added` or `user-removed`, the component calls `chatClient.getReceivers()` again, because the receivers list should be refreshed when the participants change.

3. **The user presses Enter.** Enter without Shift triggers a send.

```typescript
if (e.key === 'Enter' && !e.shiftKey) {
  e.preventDefault();
  sendMessage();
}
```

4. **`sendMessage` decides what to do.** It stops at once if the trimmed input is empty or if the privilege is `ChatPrivilege.NoOne`, the setting under which the user cannot send chat. With a receiver selected it calls `chatClient.send(inputValue, selectedReceiver)`, and with none it calls `chatClient.sendToAll(inputValue)`. The input is cleared once the send succeeds.

5. **The messages change.** A second effect, which depends on `messages`, brings the newest message into view.

```typescript
useEffect(() => {
  messagesEndRef.current?.scrollIntoView({ behavior: 'smooth' });
}, [messages]);
```

6. **Cleanup runs.** The function returned by the first effect calls `client.off` for each of the four handlers that it registered.